Rosa, a data engineer at a travel publisher, has built a research team in Managed Agents (beta): a frontier orchestrator that plans and cheap workers that read web pages. Her manager asks whether one strong agent would have cost less. She needs a fair baseline.

The Claude Cookbook notebook "Orchestrator pattern: big models for planning, small models for execution" (published July 2, 2026) builds a solo control agent for this. It runs on the orchestrator's own frontier model and gets the workers' two web tools. In Python:

```python
solo = client.beta.agents.create(
    name="solo-researcher",
    model=ORCHESTRATOR_MODEL,  # same frontier model as the orchestrator
    tools=[{
        "type": "agent_toolset_20260401",
        "default_config": {"enabled": False},
        "configs": [
            {"name": "web_search", "enabled": True},
            {"name": "web_fetch", "enabled": True},
        ],
    }],
    system=SOLO_PROMPT,  # her rigor-matched instructions
    betas=BETAS,         # the betas value passed on each call
)
```

Setting `default_config` to disabled switches off the whole toolset, and `configs` turns only `web_search` and `web_fetch` back on.